**From a plant's question to the ERP record type behind it**

Where stock sits, and which locations belong to the plant, comes from `location`. Production work orders and closed-job actuals come from `workorder`, while lots on receipts and fulfilments are in `inventorynumber`. Supplier history and heat and lot receipts draw on `purchaseorder`, `itemreceipt` and `vendor`. Demand, late orders and shipments for containment rest on `salesorder` and `itemfulfillment`. The part master, with standard and average cost, is held in `item` and `assemblyitem`, which every skill uses. Together these make up the ERP record types that the Claude for Manufacturing plugin relies on.